A pharmacology postdoc wants to try trial-odds forecasting on his own account this week. If it goes well, his department's administrator will make it available to everyone. They ask whether these are two different installs.

The Clinical Trial Forecast skill uses one file for both: `clinical-trial-forecast-<version>.zip`, found in the releases of Anthropic's anthropics/life-sciences repository.

To install it for himself, the postdoc opens Claude Science, goes to Settings > Skills > Add skill > Upload a skill, and chooses that zip.

To install it for the organization, an admin uploads the same zip in claude.ai under Organization settings > Plugins & skills > Upload a skill. The organization route carries one condition: the Skills switch on the Policy tab must be on.